The ERP administrator at a job shop is asked which exports the estimators need so that quotes rest on the plant's own records. She can pull planned operation times easily, but recorded times exist for only some parts.

The hours step of the `quote-build` skill in Anthropic's Claude for Manufacturing plugin reads both kinds. Routings come from the `routings` tab of consolidated dataset v4, or from a routing file. Operation actuals come from the `operation_actuals` tab of dataset v4, or from an actuals file.

These inputs feed the top of the skill's hours ladder, a four-rung ranking of where machine hours come from. Without routings there is no rung 1, and without actuals there is no rung 2. The skill says so per part, so each part she could not cover shows its own gap.